The `design-promo-email` skill belongs to Email Design & Copy - Automations.app, a plugin listed in the Claude marketplace. It builds branded HTML for ecommerce sales, product launches, seasonal campaigns, discounts, restocks or product announcements. According to the plugin's listing, the emails it builds come with accurate offers, product imagery and clear calls to action.